**Q: Quick licensing question before my team adopts it: under what terms is the Claude for Healthcare plugin on GitHub offered?**

It is provided under Anthropic's terms of service. The License heading in the README of the anthropics/healthcare GitHub repository contains a single sentence: "Provided under Anthropic's terms of service."

That repository is where Claude for Healthcare is published, as one plugin installed under the name `healthcare@healthcare`, with skills for payer, provider, pharma and general engineering work. Anthropic's terms of service are therefore the terms your team should read for this plugin.